**Finding where an exported artifact went**

An export can go to a device, to Google Drive or to Notion, and the Claude Compliance API reports these as `device`, `google_drive` and `notion`. A fourth case covers a Claude Docs document that was handed out as a file or as Markdown for copying and that may never have been saved; it is reported as `unspecified`. All four are values of `export_destination`, a field found on every `claude_artifact_exported` activity from `GET /v1/compliance/activities`. New values may appear over time.